`subStandards` can appear in the result of `find_standard_statement`, the Learning Commons Knowledge Graph call that resolves a standard, and it signals that the standard has sub-parts. When it is present, the k12-check-for-understanding skill (anthropics/k12-teacher-skills) treats the sub-part as usually the right anchor for the check. The skill's reasoning is that a parent standard spanning several sub-parts is too broad for a check of 1–3 items.